An agent that shows users what the model is doing from one tool call to the next may find nothing to display after switching to Claude Sonnet 5.6. The Claude API returns no error in this case, because empty content here is the model's default behavior. What arrives empty is the model's progress updates between tool calls. Response-reading code carried over from a thinking-off setup on Claude Sonnet 5.5 should be changed to account for it.